**Questions and Answers About Claude in Chrome**

*How do I know that a task calls for Claude in Chrome?*
Notice the moment when you think, "I'd love to give this context to Claude, but it lives on the web." That thought points to Claude in Chrome, which lets Claude read, click and navigate in the Chrome browser. A good first task is one that sits in a browser-based tool with no connector, that is, no direct link to Claude.

*Can it handle research across many pages?*
Yes. It suits web research that ends in something you can use. Claude can open ten tabs, extract the content of each, and write a brief from them, so you never copy text between windows.

*Our procurement portal has no API. Is that a problem?*
No. Vendor portals and customer systems are among the intended uses. Claude moves through the portal, pulls the information you need, and acts on it the way you would. The same goes for a CRM behind single sign-on, or a customer support tool in which every ticket must be triaged. You sign in to these systems yourself, and Claude works in your session.

*What should I be careful about?*
Think about reach. As with connectors, whatever is visible to you is visible to Claude, and on the open web that covers anything you have access to. Be deliberate about the access you grant. For sensitive sites, limit what Claude can act on and look over its actions before approving them.